**Planning a syllabus with Claude**

Claude, Anthropic's assistant app, can help a teacher decide the order of a course. The teacher attaches the syllabus to a chat and asks how the topics should be sequenced. As part of its answer, Claude draws a dependency graph, a map of which topics rely on which others, right inside the conversation. The graph marks the weeks that real prerequisites lock in place and the weeks that can be moved freely, so the teacher can work through the order while looking at it.